For Claude Mythos Preview, data residency is listed on a single platform, the first-party Claude API. There, both supported APIs include it: the Messages API, where `inference_geo` is set per request or by workspace default, and Managed Agents, where `inference_geo` is pinned in the agent's model configuration. The `inference_geo` setting controls where model inference runs. Neither Claude Platform on AWS nor Claude Models on Google Cloud (Anthropic managed) lists Claude Mythos Preview for data residency.